Automatic background updates that keep Claude Code on its latest version come with one install method in particular, the native install, which is also the recommended one. Homebrew and WinGet installations, by contrast, do not auto-update. What the native install sets up is a full-featured tool for managing a whole project from the command line, including file edits and command execution: the Claude Code terminal CLI.